**Reading a trace: what each bash call does in an Agent Skill session**

When Claude uses an Agent Skill, the activity shows up as bash calls. A Skill is a directory on a virtual machine, inside a code execution environment that provides filesystem access, bash commands and code execution, and Claude handles it with the commands a person would use to navigate files. This commentary follows a supported model such as `claude-opus-5-5` through a form-filling task with a custom `pdf-processing` Skill (not the pre-built `pdf` Skill).

**Call 1: `cat pdf-processing/SKILL.md`.** The result is the Skill's procedural knowledge, meaning its workflows, best practices and guidance. It includes a "Quick start" heading with this Python:

```python
import pdfplumber

with pdfplumber.open("document.pdf") as pdf:
    text = pdf.pages[0].extract_text()
```

It also includes a pointer:

```markdown
For advanced form filling, see [FORMS.md](FORMS.md).
```

**Call 2: `cat pdf-processing/FORMS.md`.** Bundled files, known as Level 3 content, are accessed only when referenced. The pointer supplies the reference, and a second bash command brings in the form-filling guide. Its text now occupies the context window.

**Call 3: running `scripts/fill_form.py`.** Suppose the instructions mention this script. Claude executes it through bash and receives what it outputs.

Calls 2 and 3 both touch bundled files, yet they affect context differently. Reading a reference file puts its contents into the window. Running a script puts in the output only, and the script's code stays outside. A trace for a request that just asked for text extraction would lack call 2, because form filling wouldn't be needed.